When the reference download for the anthropics/healthcare fraud-detection skill breaks, three files answer different questions. Oddities in a particular source's CSV are written up in `scripts/CLAUDE.md`. How each source is ingested is specified in full under `SOURCES` in `scripts/fetch-reference.js`, the script that fetches the data. For working out where a dataset comes from after that script fails, after a source relocates, or when a needed table has not been wired in yet, the document to open is REFERENCE-DATA.md.